**Only the dependent code has to wait**

Picture a script with one call that needs your permission and several that don't use its result. Those independent calls can run while you decide, although the server can delay a call. The agent and its other scripts are also free to continue. What pauses is the single call and whatever code depends on its output. If the call targets a custom tool, holding it until you allow it is your client's job. This is how approvals work with async tools, the beta feature of Claude Managed Agents in which the agent calls tools from scripts.